# Design note: limiting advisor calls over a whole conversation

**Problem.** Our agent uses the advisor tool, a beta Messages API tool that lets the executor model consult an advisor model. We want a ceiling of five consultations per conversation. The `max_uses` parameter works per turn: once a turn reaches it, further advisor calls in that turn return an error with `error_code: "max_uses_exceeded"`. The tool offers no limit spanning a conversation.

**Approach.** The client tallies advisor calls itself. At five, it takes the advisor out of the `tools` array. Past `advisor_tool_result` blocks stay in the message history, because the API accepts and retains them when the tool is absent. The executor cannot consult the advisor in those requests.

**Preconditions.** Removal waits until no advisor call is pending, meaning each advisor `server_tool_use` block has its result. The `advisor-tool-2026-03-01` header stays on, as the API needs it for the historical result blocks. Its coverage does not extend to thinking blocks.

**Thinking blocks.** Dropping the tool edits `tools`, and such edits invalidate thinking blocks already in the history. Changing the advisor's `model`, `max_uses`, `max_tokens`, or `caching` has the same effect, so lowering `max_uses` midway does not avoid the issue. If the executor model runs the prefix check, a 400 error can follow. For these conversations the client adds the `thinking-binding-controls-2026-08-01` beta header and sets the following on the removal request and each one after it:

```json
{"thinking": {"block_binding": {"prefix_mismatch_behavior": "drop_block"}}}
```

The fragment shows only that field. With it set, the API drops the invalidated thinking blocks.